On Monday mornings, the shared queue at a bicycle rental company is full of weekend messages: a broken lock, a double charge, a question about child seats. Tomasz, the shift lead, has to decide which ones matter most and who should handle each before he can answer any of them.

Deciding this is called triage, and the Customer Support plugin for Claude handles it. The plugin triages incoming tickets with structured categorization and priority assessment, so a ticket is evaluated both for what kind of issue it is and for its priority. The command for this work is `/triage`, which categorizes and routes tickets. Tomasz runs `/triage` on the weekend's messages to have them categorized and routed, and then begins answering.